**Switching my Claude app's eval from exact-match to a head-to-head judge. Do I keep the same `expected` values?**

Probably not, because the field's meaning changes with the grader:

- **Programmatic check** (exact match, substring, label from a fixed set): `expected` is the literal target value.
- **Pairwise comparison** (a judge picks the better of two outputs): `expected` is the baseline response that the new output is compared against.
- **Model-graded pointwise rubric** (a judge scores one output alone): `expected` might be rubric text written for that case, which the judge reads.

For your move to pairwise, fill `expected` with the baseline system's response to each input in place of the target strings.